**Asking about what is already in the conversation**

When the material you are curious about has already come up in your Claude Code conversation, spawning a subagent to answer is not the best route. There is a command for this case whose reply stays out of the conversation history. It cannot use any tools, so it suits questions about what the conversation holds. That command is `/btw`.